The quickdesign skill in the anthropics/claude-plugins-community repository has a firm rule about Seedance, the video model that the QuickDesign CLI offers as Seedance 2.0: Claude must never let it burn captions into a video through the prompt. According to the skill, subtitles that Seedance derives from the prompt hallucinate, producing partial sentences, paraphrased words and wrong timing. The dedicated subtitle endpoint behind `quickdesign video subtitle` runs real automatic speech recognition (ASR) on the generated audio instead, so the skill sends captioning there.